**Keeping a deployment in step with its agent**

When an agent's tools or model setting change, a Managed Agents deployment that points at the agent needs updating too. With file-based management, no separate step is involved. Editing `agents/summarizer.md` and syncing produces a fresh version of the agent, and resources referencing it, such as a deployment with `agent: ../agents/summarizer.md`, are brought along in the one run. The workflow for every file-managed resource is to modify the file and repeat `ant apply` from the Anthropic CLI.